Reviewers at Jonas's university admissions office keep sending his campaign briefs back. The headings don't match the office's template, and the slides he makes a few days later drift from what the brief says.

Two prompt habits in Claude Cowork address these problems. The first is naming the sections. When Jonas lists objective, audience, message, channels, timeline and metrics up front, the brief follows the team's template instead of a generic outline that reviewers have to remap.

The second is requesting both deliverables at once. Including "build a short deck from the brief" in the same prompt produces the kickoff deck in the same pass, so the brief and the slides tell the same story.

Jonas keeps his notes, template and brand guidelines in the working folder, the folder he has given Claude access to in the Claude desktop app.